Extra token cost and an interactive way of working are the two conditions a user should accept before installing Anthropic's learning-output-style plugin. The token cost comes from the additional instructions the plugin adds to sessions. The interactivity comes from learning mode, where Claude is encouraged to request code from the user at decision points. The plugin's README tells people who are not fine with these not to install it.